Marisol answers support calls for a hotel chain. A guest reads her a code so she can join his shared session, and when she types it in, the screen returns a message and a five-digit number. She wants to know what to tell her IT team.

On the Zoom-hosted CoBrowse agent desk, error code `30308` means the pincode is not found. It appears with the message `Cobrowse code not found`. The pincode is the PIN an agent enters to join the session a customer has started.

The cobrowse-sdk troubleshooting guide in the Zoom plugin, a partner-built Claude plugin, documents this under "Agent Desk Error `30308` (Pincode is not found)". One of its fixes applies directly to her call: the agent re-enters a fresh PIN from a newly started customer session. Marisol reports both `30308` and the message text to IT.